**Choosing the endpoint for tracking skills**

To measure how much an organization uses skills, the plugin report in the Claude API's beta organization analytics is the wrong place to look. A skill used with no plugin attached never appears in `GET /v1/organizations/analytics/plugins`, and outside Claude desktop app sessions that can include skills a member enabled on their account. Even the `third-party` row misses it, since that row only gathers activity from plugins that arrived without a name. The endpoint meant for skill tracking is `/skills`.